**Q: So I approved a connector through the Admin API and got a 503, but I think the connector actually went live? The error code was `block_not_removed`. Did it work or not?**

Most of it worked. HTTP 503 with `block_not_removed` from the Approve Connector Request endpoint (`POST /v1/organizations/connector_requests/{directory_connector_id}/approve`) means the connector was enabled and the Connector Request was approved, but its Connector Request Block could not be removed. That block is what stops members from asking for the connector. Approving runs in steps that each take effect on their own, so the completed steps stay done.

To finish, repeat the same request or delete the Connector Request Block.

This endpoint is part of the beta Connectors API for Claude Enterprise organizations, excluding those with HIPAA readiness enabled. Every request needs `anthropic-beta: ce-connectors-2026-09-16`.